**Q: A colleague deleted the project we pushed out through our config. I assumed it would reappear. How do we get it back to her?**

It won't reappear. In Claude Desktop on third-party platforms (3P), once a user deletes their copy of a managed project, that project doesn't come back for that user, even though the entry is still in `managedProjects`.

What you can do is list an entry with a new `id`. Claude Desktop treats it as a new project and creates it for everyone, so your colleague gets it, and so do all the other users. Anyone who still has the earlier copy keeps it even if you remove the old entry. Managed projects are available in Claude Desktop 20.10192.0 or later.